**Rules for the `oauth.clientSecretHelper` script**

`oauth.clientSecretHelper` names a script that prints an OAuth client secret for a `managedMcpServers` entry in Claude Desktop on 3P (third-party). Its standard output must be exactly this object, with no other keys or lines:

```json
{"clientSecret": "…"}
```

Any other output stops the server from connecting. The script must exit with code `0` within 30 seconds. It runs with no arguments each time the server connects and each time its sign-in is renewed in the background, so it should not prompt the user.